When the end of the prompt is a fine place for the cached prefix to stop, a Claude API developer can skip marking blocks by hand. Explicit breakpoints give exact control over position, though they are capped at 4 per request. The hands-off route lets the API find the last cacheable block and place the breakpoint there. It is switched on by giving `messages.create()` a top-level argument, `cache_control={"type": "ephemeral"}` in Python, next to the request's other parameters and outside any content block.